A team lead who once tried an automated review bot remembers her developers ignoring nearly everything it said. Before trying another, she wants evidence that people actually find the comments useful and act on them. Anthropic's case study on Graphite, whose AI code reviewer is powered by Claude, reported two numbers that speak to this. The first is a 96% positive feedback rate on the AI-generated comments. The second is a 67% implementation rate for suggested changes, which means 67% of the AI's suggestions led to code changes. The two figures measure different things: one records how developers rated the comments, and the other records how often a suggestion ended up altering the code.